**Troubleshooting: message helpers lose the tool call in a Claude conversation**

**Situation.** A Python project that calls the Claude Messages API builds its history with two helper functions, `add_user_message` and `add_assistant_message`. After tools are enabled, so that Claude can ask the project's code to run a function, the saved assistant turns contain a sentence of explanation but no trace of the requested call.

**What to inspect.** Look at `response.content`, the content list of the reply returned by `client.messages.create()`. Its entries are called blocks, or alternatively "parts". A reply that uses a tool typically has two of them:

- a text block, in which Claude explains in readable language what it is doing;
- a ToolUse block, which tells the project's code which tool to call and which parameters to use.

The Claude Academy course on Claude with Google Cloud's Vertex AI gives a reference case. For the question "What is the exact time, formatted as HH:MM:SS?", the reply's ToolUse block asks for `get_current_datetime` with `date_format` equal to `"%H:%M:%S"`. If a block like this appears in the response but only the text reaches the history, the helpers are the place to look.

**Cause.** Helpers written for text-only chats likely support a single text block and nothing more. A tool-enabled conversation produces more complex content structures than they were built for.

**Fix.** Update both functions to handle multi-block content, including tool use blocks. For the assistant turn, the entry that ends up in the `messages` list should hold all of the blocks:

```python
messages.append({
    "role": "assistant",
    "content": response.content
})
```